A documentation fix at Anthropic merged the same evening that a product manager asked Claude Tag whether one was in flight. The problem was Analytics API documentation implying an Admin key could pull Pro and Team usage, which had confused a customer. After Claude Tag opened the fix, it cleared three steps: no blocking findings from Code Review, sign-off from a docs reviewer, and a pass from Claude Approvals. Anthropic told this story to illustrate Claude Ship.